**Choosing a TTS method for both speed and natural speech**

A developer voicing Claude's streamed replies wants audio that starts quickly and also flows naturally. Sentence-by-sentence text-to-speech delivers the speed but loses smooth rhythm, stress and intonation between sentences. Getting both takes a method that carries context from chunk to chunk and sends back audio whenever a piece is ready. The Claude Cookbook notebook "Low latency voice assistant with ElevenLabs" credits the lowest latency and best audio quality to the ElevenLabs WebSocket API.